**The `ListPlugins` tool description in Claude Code 2.1.275**

`ListPlugins` is a tool available to Claude that lists the plugins enabled on the user's claude.ai account. It does not list plugins installed locally with the `/plugin` command. Claude Code 2.1.275 improved the tool's description so that Claude knows this distinction between account-enabled plugins and locally installed ones.